Alex Wang, Applied AI at Rogo, contrasts finance work with public finance benchmarks, which Anthropic's article "How to evaluate new models" says usually test a sub-skill or a final number with the source text handed to the model. "Finance holds its people to a higher bar," Wang said. In Wang's account, judgment is exercised before the core analysis begins, from determining the appropriate sources, whether filings, transcripts or market data, to reconciling the nuances specific to each company or transaction.